**The video-sdk/windows skill: version and starting point**

`video-sdk/windows` is a skill in the partner-built Zoom plugin, which is published in Anthropic's knowledge-work-plugins GitHub repository. It gives guidance for developing with the Zoom Video SDK on Windows, a C++ library, and states that it is based on Zoom Video SDK for Windows v2.x. Among its documents, the skill singles out the SDK Architecture Pattern (`concepts/sdk-architecture-pattern.md`), calling it "your key to unlocking the entire SDK" and telling readers, "Read it first!"